**Connected a tool to Claude Tag, went back to my earlier thread, and Claude says "I can't reach…". Is the key bad? Should I redo the connector?**

Try a fresh thread before you change anything. When Claude Tag answers "I can't reach…" in a Slack thread that began before you connected the tool, the cause is that Claude wasn't told about the new connector in that thread. Starting a new thread is the fix.

In the new thread, you can confirm the connection by asking:

```text
@Claude what can you access from this channel?
```

If the tool is missing from that list too, open **Claude's connectors** under **Claude's access** at `claude.ai/admin-settings/claude-tag` and check that the tool is there and applies to the channel.